**Q: Nothing changed in my setup, yet a profile that has worked with `ant` for ages now gets auth failures. Should I start digging through proxy settings and config files?**

Log in again before debugging anything else:

```sh
ant auth login --profile <name>
```

A profile created by `ant auth login` in Anthropic's `ant` CLI relies on a refresh token, and refresh tokens eventually hard-expire. The expiry doesn't slide with use, so a profile that you call constantly still reaches its end. That is why a fresh login is the first step whenever a previously working profile starts failing auth. If you use the Ruby gem, read its authentication notes before logging in again. For CI, servers and containers, use Workload Identity Federation, since interactive login is meant for development on your own machine.